**`url` entries in `blockedMarketplaces` and cloned repositories**

A `url` entry in the Claude Code managed setting `blockedMarketplaces` also applies to `https://` repository URLs that Claude Code clones instead of fetching, for example a bare `github.com` or `gitlab.com` repository URL. When an entry names such a URL, the user cannot add it as a plugin marketplace. The comparison disregards a `.git` suffix and any ref the user appends after `#`. This behavior needs Claude Code v2.1.232 or later.

```json
{
  "blockedMarketplaces": [
    { "source": "url", "url": "https://github.com/untrusted-org/plugins" }
  ]
}
```